**I'm new to Anthropic's clinical-trial-protocol skill and want to get to the part that drafts the title page and the first sections. Which files need to be in place beforehand?**

That part is Step 2, the Clinical Protocol Foundation subskill of the clinical-trial-protocol skill in the anthropics/healthcare repository, and it lists three required inputs. Two of them are waypoints, the saved files that the skill's steps read from and write to:

```
waypoints/intervention_metadata.json
waypoints/01_clinical_research_summary.json
```

The first holds metadata about the drug or device, such as its type, name and indication. The second is the clinical research summary from Step 1. The third prerequisite is at least one protocol template, meaning a `.md` file, in the `assets/` directory.